**Q: I name my saved portfolios pretty loosely, and plenty of my clients hold the same model. How does Claude decide which one belongs to the family I'm meeting?**

It goes by the name, read the way an advisor would read it. Because advisors name these objects themselves, the `/pre-meeting` skill in Anthropic's Claude for Financial Advisors plugin tells Claude not to match by exact string. "Henderson Family", "Hendersons Q2 60/40" and "Henderson Family — Pre-Meeting 2026-06-24" would all be candidates for the Hendersons. Holdings alone don't settle it, since another client on the same model can hold the same funds. A saved portfolio whose name isn't the household's is never used without asking you, whatever it holds; at most it is a candidate in that question.